**Q: First week with Claude. A tutorial used a capability that isn't in the standard API yet. Is there a way for me to opt in, and what's the catch?**

You opt in per request. Name the feature in the `anthropic-beta` request header, or, with a Claude SDK, pass the name through the `betas` parameter (its Python spelling) and let the SDK send the header. This is how the Claude API exposes experimental features and new model capabilities before they join the standard API.

```http
anthropic-beta: BETA_FEATURE_NAME
```

Replace the placeholder with the exact name from that feature's documentation.

The catch is that betas are experimental. A beta can get breaking changes, which come with notice. It can be deprecated or removed. Its pricing or rate limits can be different, and some regions may not offer it.